`anthropic-beta: webhooks-2026-10-07` is the beta header that every request to the Claude API's organization webhook endpoints API must include. That covers calls such as `GET /v1/organizations/webhooks/{webhook_endpoint_id}`, which retrieves an organization webhook endpoint by ID. When the header is left off, the Claude API answers with `404`, exactly as if the API did not exist.